Prosper Global protects the communities behind its reports in two ways, according to Nayid Orozco, who runs the humanitarian organization's Claude deployment. On data, it screens and redacts direct identifiers and the most sensitive content before anything goes into Claude. Orozco said inputs and outputs are retained for a default period for abuse detection and then deleted, that customer data is never used to train the models under its Enterprise commercial terms, and that all this was documented in a formal privacy impact assessment. On oversight, it kept a human in every loop that mattered.